**Migration note: moving an MCP tunnel stack to a managed Kubernetes cluster**

After a move between clusters, an MCP tunnel on Claude Platform (research preview) can stop reaching upstream MCP servers although the proxy configuration is unchanged. The addresses changed underneath it: some managed Kubernetes distributions allocate the Service CIDR, the block that Service addresses come from, outside the RFC1918 private ranges that the tunnel proxy dials by default.

**Symptom.** The proxy logs `IP validation failed: <ip> is not a private address`, meaning the upstream hostname resolved outside those ranges.

**Confirmation.** Ask the new cluster for the address of its `kubernetes` Service:

```bash
kubectl get svc kubernetes -n default -o jsonpath='{.spec.clusterIP}'
```

If the answer is not a private address, find the cluster's Service CIDR and add it to the proxy's `upstream.allowed_ips`.

**Shape of the setting.** This example from `config/mcp-proxy.yaml` shows the format:

```yaml
upstream:
  allowed_ips:
    - 10.0.0.0/8
    - 172.16.0.0/12
    - 192.168.0.0/16
    - 127.0.0.0/8       # loopback, for local testing only
```

For the migrated stack, the Service CIDR becomes another list item, and the loopback item is left out because the cluster is not a local test.

**Two mistakes to avoid.** Listing the Service CIDR alone drops the RFC1918 default, since the setting overrides it; every private range still used by other upstream servers must appear in the list. Listing `0.0.0.0/0` silences the log message by disabling the proxy's server-side request forgery (SSRF) protection entirely, and should be avoided outside local testing. Any other legitimate non-private upstream gets the narrowest CIDR that covers it.